**Q: My self-hosted sandbox worker can't authenticate on Claude Platform on AWS with its Console environment key. What should it use?**

Console environment keys don't work on Claude Platform on AWS. A worker for self-hosted sandboxes (beta) authenticates there with IAM/SigV4 or an AWS-Console API key, plus `AnthropicSelfHostedEnvironmentAccess`.

Two more limits apply on this platform once the worker connects. Sessions on self-hosted environments cannot attach memory stores. The endpoint that lists work is also unsupported:

```
GET /v1/environments/{id}/work
```

The other work endpoints function, so only code that calls this list endpoint has to change.